A debugging panel that showed thinking summaries on Claude Sonnet 4.6 (`claude-sonnet-4-6`) goes blank after a move to Claude Sonnet 5.6 (`claude-sonnet-5-6`), and a changed default explains it. Claude 4.6 and earlier models return summaries unless told otherwise, whereas Claude 4.7 and later models, along with Claude Mythos Preview, return `thinking` blocks with an empty `thinking` field. The field behind this is `display` in the Messages API `thinking` parameter, defaulting to `"summarized"` for the first group and `"omitted"` for the second. Sending `thinking: {"type": "adaptive", "display": "summarized"}` restores the summaries.